Luis, an AWS administrator at a travel startup, has been asked to have Claude inference data written to an Amazon S3 bucket that the company owns. He has the bucket, the account ID and an API key.

External Storage fits: Anthropic writes inference data to the bucket from each Workspace it is attached to. He registers it with the Claude API's beta Create External Storage endpoint:

```bash
curl https://api.anthropic.com/v1/organizations/external_storage \
    -H 'Content-Type: application/json' \
    -H 'anthropic-version: 2026-10-21' \
    -H 'anthropic-beta: efs-2026-10-01' \
    -H "Authorization: Bearer $ANTHROPIC_API_KEY" \
    -d '{
          "provider_config": {
            "account_id": "111122223333",
            "bucket_name": "acme-safety-retention",
            "region": "us-east-1",
            "type": "aws"
          },
          "user_profile_id": "uprof_01SDCCSbTxrXDpWc1phhtcfK"
        }'
```

The `account_id` has 12 digits, and `bucket_name` omits `s3://`. The optional `user_profile_id` can't be changed later: it limits attachment to Workspaces with that profile, and the bucket's setup must name the same ID. The storage is saved as `pending_configuration` and verified when activated.